**Requirements: nightly consistency job for Claude Tag**

**Scope.** The job belongs to our pipeline, the scripts that configure Claude Tag through the beta Claude Tag API (Claude Enterprise organizations only). Our organization normally keeps read-only mode on, which stops most manual Claude Tag changes in claude.ai and Slack.

**R1. Compare Bundles.** For every Claude Tag Bundle, the job compares four things with the values that the pipeline set: repositories, plugins, credentials, and domains. Bundles give Claude its access to such resources, and read-only mode lets some manual Bundle changes through.

**R2. Word the report carefully.** A run with no differences prints "no differences in the compared fields". It must not claim that nobody changed a Bundle, because this comparison catches only some of the changes that the mode allows.

**R3. Do not try to query the mode.** The Claude Tag API has no endpoint that reads or changes it. The report ends with a reminder that an organization owner can check the state in claude.ai, on the **Advanced** tab of Claude Tag's **Slack** page, which is also where owners turn it on and off.

**R4. Set values again after the mode has been off.** From the moment an owner turns the mode off until an owner turns it back on, it refuses nothing. A manual change made in that time, such as turning Claude on in a channel where the pipeline turned it off, stands until the pipeline sets that value again. The job therefore offers a run that sets all of the pipeline's values, for use once the owner confirms that the mode is on.